**Whose rules apply when an app launches Claude Code?**

Farida builds an internal release tool on the Agent SDK. Her tool hands its own rules to each Claude Code session it starts, but the company's laptops also carry a policy deployed by IT, and she wants to know what decides whether her rules count.

The deciding key is `parentSettingsBehavior`, a Claude Code setting. It chooses whether Claude Code applies managed settings supplied by an embedding host process, such as the Agent SDK or an IDE extension, when an admin-deployed managed tier is also present.

Farida can't set it herself in `~/.claude/settings.json` or in the project's `.claude/settings.json`. Its scope is Managed only, meaning the settings that an organization deploys. Claude Code reads it from the admin source that it selects by rank, so IT has to put `"first-wins"` or `"merge"` in that source.